Claude Compliance API integrations connect Anthropic's Claude to over 100 security and compliance tools. Anthropic's changelog groups those tools into eight areas: data loss prevention (DLP), SASE, data security, SIEM and security operations, identity, eDiscovery, AI security posture management, and AI observability and telemetry. IT and security teams on Claude Enterprise and the Claude Platform can send Claude data to tools in these areas.